Does upgrading an MCP connector integration mean sending two MCP beta headers? It does not. On the Claude API and on Claude Models on Google Cloud (Anthropic managed), the September 2026-dated beta contains what `mcp-client-2025-11-20` provides, so the older value comes out of the header list and the newer one takes its position. The value to send is `mcp-client-2026-09-15`.